**Q: I spotted something called HyperFrames while browsing Claude plugins. Did Anthropic build that one?**

No, HyperFrames is made by HeyGen. It is a plugin listed in the Claude plugin marketplace on claude.com, and the listing names HeyGen as its maker, opening with the words "HyperFrames by HeyGen." HeyGen sums up the plugin in four words: "Write HTML, render video." In other words, HTML is what gets written and video is what gets rendered. The marketplace page for the plugin is at https://claude.com/marketplace/plugins/hyperframes, and it includes a "View source" link for the plugin's source.